**Case study: retiring `bash` from an inbox agent on Claude Managed Agents (beta, Python)**

A retailer's agent answered order-status emails by calling the order API from `bash` with a credential. Since `bash` runs any command and anyone can send an email, a crafted message could have told the agent to use that credential in other ways.

**Options weighed.** Three designs are recommended when an agent must read outsiders' text and also act:

1. A multiagent split, with a lead agent directing a web-reading fetcher and a writer that changes files or records. This agent read no webpages, so the split fit poorly.
2. Human approval, keeping `bash` under `always_ask` so that a person allows each call. This is the route for an agent that must retain `bash`.
3. One narrow custom tool that the application runs, validates and holds the credential for.

**The change.** The team chose the third and declared this entry in `tools`:

```python
{
    "type": "custom",
    "name": "lookup_order",
    "description": "Look up one order by its ID. Returns the status, the items, and the delivery date.",
    "input_schema": {
        "type": "object",
        "properties": {"order_id": {"type": "string"}},
        "required": ["order_id"],
    },
}
```

The API key moved into the application, leaving the agent without `bash` or a credential. The tool stayed on `always_allow`, on two conditions that both held: it only reads, and the application verifies that the requested order is the sender's.

**The rollout.** An agent update swaps out the whole `tools` array, so the team resent every entry worth keeping along with the new one. The update applied to new sessions only. The team then pointed its deployment, which was pinned to the old version, at the new one. A coordinator agent listing the inbox agent in the `predefined_agents` list of its `subagents` had also kept its pinned version and needed its own update.